**Q: Project documents in the Claude Compliance API: what can I do with one, and can I skip downloading the body?**

Three operations are available, all addressed by the document's own ID, with no project ID in the path:

```
GET    /v1/compliance/apps/projects/documents/{document_id}
GET    /v1/compliance/apps/projects/documents/{document_id}/metadata
DELETE /v1/compliance/apps/projects/documents/{document_id}
```

The first GET retrieves the document's content and detailed information about it. To skip the body, use the second one: appending `/metadata` returns the project document's metadata without the content body. The DELETE request removes the project document for compliance purposes. It shares its path with the content request, so only the HTTP method distinguishes the two.